`model.save()` and `scvi.model.SCVI.load()` store and restore a trained scVI model in the scRNA-seq integration workflow of the scvi-tools skill, in Anthropic's bio-research plugin. Saving takes a path, `"scvi_model/"` in the example. Loading takes the same path together with the AnnData object holding the dataset, passed through the `adata` argument.

```python
model.save("scvi_model/")

model = scvi.model.SCVI.load("scvi_model/", adata=adata)
```